**One removal and one comparison before the chart goes back in**

Only two things get attention in the sandbox values file when you recover a self-hosted Claude Managed Agents environment on GKE. The images named by `image.tag` or `image.references`, if present, must correspond to the server's release, and `gke.sandboxAPIVersion` has to go if it's set. Editing another `gke` or `egress` value is off limits because old policies aren't removed. After the edit come the new install, the owner-reference update from step 6 of the `v1beta1` move, and last the removal of leftover volumes, completing the sandbox chart reinstall.